Two different failures reach the same handler in a patch that Deshawn, a bootcamp graduate, is writing for Anthropic's Python SDK. To separate them, he plans to look for a particular phrase in the error's wording and branch on whether it appears. It passes on his laptop, and he asks a mentor whether it is good enough.

His mentor points to the `CLAUDE.md` contributor guide in anthropics/anthropic-sdk-python, which lists "Matching the text of an error" among its design mistakes. The rule is absolute: never tell cases apart by matching text in a `TypeError` or any other exception. The reason given is that this text changes without notice. A branch that depends on today's wording could therefore stop matching later. Deshawn removes the string search and reworks the patch so that no decision rests on what an exception's message says.